A question about two cities could lead `claude-opus-5-6` to request a weather tool more than once in the same response. To hold it to one call or none in the Python SDK, leave the model, token limit, tools and messages as they are and add a single argument:

```python
response = client.messages.create(
    model="claude-opus-5-6",
    max_tokens=1024,
    tools=tools,  # tool definitions
    messages=messages,  # the conversation
    tool_choice={"type": "auto", "disable_parallel_tool_use": True},
)
```

Here `client` is an `Anthropic()` instance, and the added argument is `tool_choice`.